**Decision guide: which variations apply to your Kubernetes upgrade of self-hosted Claude Managed Agents?**

Answer these questions before the maintenance window. They decide how you back up and restart.

**Which connection string does the backup use?** If `migrate.database.url` has a value in the server values file, take it. If not, fall back to `database.url`. In both cases omit the password, which you type when prompted, and make any certificate path refer to a local copy. The string goes into this command, which encrypts the dump with the `age` tool and the public key `cma-backup.agepub`. `<old-version>` is the release you are upgrading from.

```bash
set -o pipefail
PGSSLMODE=require pg_dump -d '<connection-string>' -Fc \
  | age -r "$(cat cma-backup.agepub)" -o cma_server-<old-version>.dump.age
```

**Did you ever rotate the encryption key over a possible leak?** Then replace the signing key between the backup and the start of the new release.

**Do your servers autoscale?** The ordinary `helm upgrade` won't bring stopped servers up in that case, so use the two steps for autoscaled servers.

**Is the cluster GKE 1.36.3-gke.1767000 or later, with sandboxes on the `v1alpha1` API?** Follow the steps for your GKE version to upgrade the sandbox chart. On other clusters, wait for the server chart upgrade to succeed and then run the command below once for each environment, adjusting the Helm release name, namespace and sandbox values file. It restarts the dispatcher, which manages sandboxes.

```bash
helm upgrade cma kubernetes/chart --namespace cma -f cma-values.yaml --wait
```

**Do you connect through `kubectl port-forward`?** Restart it after the charts are upgraded.